**Copying Claude Office add-in data before a rebuild**

A computer that is about to be rebuilt may hold the only copy of someone's Claude Office add-in data. Conversations, uploaded skills, MCP registrations, memory and settings all sit in browser storage on that device, with no backup at Anthropic and no way for Anthropic to load them back into the add-in. An administrator who wants a copy first can follow the `export-data` command, part of the `claude-for-msft-365-install` plugin that Anthropic publishes in its anthropics/financial-services GitHub repository.